**Replacing a hold that sat at the top level**

Yuki inherited a configuration in which one company-wide switch protected idle sessions, while the sales and support teams have policies with short periods of their own. She plans to fix only the top level.

That would miss those teams. Claude Desktop on third-party (3P) stopped reading `sessionRetentionHold` on December 17, 2026. A hold in a Claude apps gateway's catch-all policy (`match: {}`) also covers users of every other policy that leaves the key out. A hold in the Enterprise Admin Console's organization-wide settings likewise covers every per-group permission policy that omits it.

Yuki sets `chatSessionRetentionDays`, `taskSessionRetentionDays` (`coworkSessionRetentionDays` on a gateway or before Claude Desktop 19.28495.0), and `codeSessionRetentionDays` to `3650` where the hold is and in every policy that sets any of the three. No policy needs adding or reordering.